`credential_read_only` and `domain_read_only` are error codes from the Claude Tag API, which is in beta and available to organizations on a Claude Enterprise plan. The first concerns a bundle's credential, which lets Claude call a service without seeing the secret. The second concerns a domain entry, which lets Claude reach a service that needs no credential or blocks a host. Both have the same remedy: make the change to that credential or domain entry in claude.ai rather than through the API.